Approximately 100 malicious AI models have been found on major platforms by security researchers, and some of them open reverse shell connections when loaded. Separately, the PyTorch dependency confusion attack showed that a malicious package can steal sensitive data such as SSH keys while it is being installed. Anthropic's "Zero Trust for AI Agents" guide cites both cases as tool supply chain risks, which reach agent frameworks, API integrations and MCP (Model Context Protocol) servers.